Three tools, `search_codes`, `lookup_code` and `validate_code`, come from the ICD-10 Codes connector bundled in the Claude for Healthcare plugin. One skill in that plugin routes every diagnosis code lookup through them and asks for neither shell nor network access on its own behalf. The skill in question, which extracts billable codes from clinical notes, is the ICD-10-CM Coding Skill.